**Worked example: a toxicity in a blinded drug trial**

Suppose a researcher uses the clinical-trial-protocol skill from Anthropic's anthropics/healthcare repository to draft a blinded trial of a drug that needs dose modifications. The skill's Step 3 file, `references/03-protocol-intervention.md`, offers these example dose levels for Section 6.2:

| Dose Level | Example dose | % of Starting Dose |
|---|---|---|
| Level 0 (Starting) | 200 mg | 100% |
| Level -1 | 150 mg | 75% |
| Level -2 | 100 mg | 50% |
| Level -3 | Discontinue | 0% |

A participant at 200 mg develops a toxicity specified for reduction. The rule is one level down, so the dose becomes 150 mg, and it does not return to 200 mg because re-escalation is not allowed. A second reduction gives 100 mg. The draft must cap the number of reductions, typically at 2-3 levels, and a recurrence at the lowest level means permanent discontinuation.

Treatment also ends permanently if a Grade 4 toxicity returns after a reduction, if the lowest level cannot be tolerated, or if the toxicity outlasts the maximum hold period. The same applies to life-threatening toxicities that the protocol lists and to a decision by the participant or investigator.

Now suppose a medical emergency makes it necessary to know the participant's treatment. Section 6.4 permits emergency unblinding in that case, by a 24/7 phone line or break-the-seal envelope, with documentation, and the draft specifies whether the participant then continues or discontinues. Planned unblinding comes at a stated point, after database lock or after the primary analysis.

Such drafts are preliminary and are not medical advice.